**Q: Is `computer_20251124` dead everywhere for Claude Sonnet 5.5, or does it depend on the cloud?**

It depends on the platform. On the Claude API and Google Cloud, sending that computer-use tool type to Claude Sonnet 5.5 returns a 400:

```
'claude-sonnet-5-5' does not support tool types: computer_20251124.
```

On those two platforms, declare the newer toolset:

```json
{
  "tools": [{"type": "computer_toolset_20260801"}]
}
```

Amazon Bedrock still accepts the earlier tool for Claude Sonnet 5.5, so an existing Bedrock deployment keeps working. Don't extend that allowance to later models: Claude Sonnet 5.6 and Claude Opus 5.6 reject `computer_20251124` on Bedrock too.